**Selecting an Opus version for Claude Code**

When a Claude Code terminal session should run on a specific Opus release, you need that release's exact identifier. Opus 4.5 is the one with a date in it, `claude-opus-4-5-20251101`. Opus 4.6, 4.7 and 4.8 use `claude-opus-4-6`, `claude-opus-4-7` and `claude-opus-4-8`. For Opus 5 the string is `claude-opus-5`, and for Opus 5.5 it is `claude-opus-5-5`. Claude Code supports all six. This command launches a single session on Opus 4.5:

```bash
claude --model claude-opus-4-5-20251101
```